Halfway through a long session, the developer of a solar-panel monitoring dashboard improves the phrasing of her coding agent's per-turn reminder. Her Python harness rebuilds the history from a constant, so every past copy silently takes on the new text.

With Claude Fable 5.1 this does damage. The reminders are turn-scoped system messages: `role: "system"` entries with `clear_at: "next_user_message"`, in beta under the header `mid-conversation-system-clear-at-2026-08-21`. Rewriting or deleting an earlier one is an edit to earlier turns, even after the Claude API has cleared it, and it invalidates the thinking blocks that followed it.

The harness should store past messages as they were sent and put the improved wording only in the next appended copy. Keeping the old copies is free, because cleared messages cost no input tokens and the model doesn't see them.